Gumloop, an AI agent platform listed on the Claude Marketplace, gives a company's IT function four controls, according to its listing: which models agents use, what data they can access, what actions they can take and how much they can spend. Under the heading "Stay in control," the listing names company-wide control of access, approved tools, models, data movement and spend.